Variety across design runs, once something a developer might have sought through `temperature`, can come from a short menu of choices. Each entry on the menu gives a background hex, an accent hex and a typeface, followed by a one-line rationale. Ask for 4 distinct entries tailored to the brief, have the model ask the user to pick one, and limit implementation to the selected direction. On Claude Opus 4.8 this propose-options approach breaks the persistent cream-and-serif default and puts the decision with the user.